**Errors when writing `environment_id`**

Writing `environment_id`, the Claude Tag API setting for where sessions run, can fail in two ways tied to the ID:

| Case | Status |
| --- | --- |
| An environment or self-hosted runner pool that the organization doesn't have | `404` |
| An archived environment | `400` |

A restricted pool follows separate rules. The Claude Tag API is in beta, and only Claude Enterprise organizations can use it.